**Q: We want to run Claude Managed Agents sessions on our own Kubernetes cluster. What actually picks up the work and starts pods?**

That job belongs to `cma-dispatcher`, and you run one copy per Claude Managed Agents (CMA) environment per Kubernetes namespace. It polls the environment's work queue using the environment key. Each session gets its own sandbox pod, provided through Kubernetes Agent Sandbox. The dispatcher hands that pod the work item's secret payload, which embeds the session-scoped token. It acks the work item only after the pod has collected it, so a work item that no pod has picked up stays unacknowledged. Two environments in the same namespace need two dispatchers.